A coding bootcamp starts a new cohort every few weeks, and each cohort builds projects with Claude. The staff developer wants a separate area for each cohort, with the right people in it, and wants to retire that area after graduation without doing it all by hand.

Workspaces on Claude Platform fit this cycle because they can be managed via API as part of organization management. Workspaces can be created, listed and archived, and workspace members can be managed via API too.

Her enrollment script can create a workspace when a cohort begins and manage its members as the roster changes. It can list workspaces to see what exists and archive one when the cohort finishes. The operations are described at `https://platform.claude.com/docs/en/manage-claude/workspaces.md`.